Setting `worktree.baseRef` to `"head"` tells Claude Code to branch each new git worktree (a separate working directory for an isolated session) from your local `HEAD`. In a Claude Code settings file, `baseRef` is nested inside a `worktree` object:

```json
{
  "worktree": {
    "baseRef": "head"
  }
}
```

This replaces the default value, `"fresh"`, under which worktrees start from the repository's default branch on the remote. After the change, new worktrees carry your unpushed commits.